**Got pilot token counts for my Claude app's eval. How do I turn them into a total?**

Price the pilot's median input and output tokens at the model's $/MTok rates to get $C, the cost per case. The full run costs `N cases × R reps × $C`, where reps are repetitions of each case. Write out the working so that every assumption can be inspected:

```
Pilot: M cases, median ~Xin / ~Xout tokens (range Xlo-Xhi).
At <model> prices ($A/MTok in, $B/MTok out): ~ $C/case (range $Clo-$Chi).
Full run = N cases × R reps × $C ~ $Y (range $Ylo-$Yhi), ~Z minutes.
```

M is the pilot size and Z the expected duration. Cache writes, cache reads and judge tokens are priced in as well when the run has them.